**Finding the concrete enforcement trigger**

An Instagram account using a near-identical mark on unrelated goods is the test case for drawing out what really prompts a team to enforce its IP rights. Claude is directed to raise a scenario like this, gently, whenever an answer stays general, as "we send letters when it's a real problem" does, and to ask for the trigger. The goal is an enforcement posture specific to the user. The instruction, headed "Don't write a generic posture," appears in the cold-start-interview skill of the ip-legal plugin in Anthropic's claude-for-legal repository.